**Counting buckets before choosing where to run**

A hotel-concierge chatbot team is comparing three ways to run Claude and wants to know what storage it must supply on each. With Enterprise Frontier Safeguards (EFS, in beta), the answer has one fixed part and one part that varies.

The fixed part is Sealed Safety Data: prompts, responses, and model reasoning, encrypted in Anthropic's format. EFS requires a bucket in the team's own cloud account for it on every platform.

The variable part is storage for Transcripts (readable copies of prompts and responses) and Safety Cases (records with details such as status and policy categories):

- Claude Platform on AWS: required.
- Claude Models on Google Cloud (Anthropic managed): required.
- Claude Platform: optional.

The plan therefore includes customer-owned storage in all three options, and only Claude Platform lets the team skip a Transcript and Safety Case destination.